Kept thinking depends on `system` staying the same across requests, and its test must run on one model throughout. A Python test of Claude API compaction (beta) gets this by defining the values once and reusing them, even on the summarizing call. Replies are stored as `{"role": "assistant", "content": response.content}` so that thinking blocks are returned. The shared constants are `MODEL` (`"claude-fable-5-1"`), `SYSTEM`, `BETAS` (`compact-2026-09-04` and `thinking-binding-controls-2026-08-01`) and `THINKING`, annotated as `BetaThinkingConfigParam`.

```python
THINKING: BetaThinkingConfigParam = {
    "type": "adaptive",
    "block_binding": {"prefix_mismatch_behavior": "error"},
}
summary = client.beta.messages.create(
    model=MODEL, max_tokens=16000, system=SYSTEM, betas=BETAS,
    thinking=THINKING, messages=history[:2], compaction={"type": "summarize"},
)
```